**`"error"` versus unset for `prefix_mismatch_behavior`**

`prefix_mismatch_behavior` lives under `thinking.block_binding` (beta `thinking-binding-controls-2026-08-01`). It governs the outcome where the history-editing check isn't enforced for every account, as on Claude Opus 5.5 and Claude Fable 5.1. With `"error"`, a `thinking` block whose preceding conversation changed always yields the 400 "The block is bound to a different conversation". With no value set, that 400 is possible but not certain. Bedrock and Vertex add a date: the possible 400 applies to accounts and projects whose first use of Claude there was on or after August 31, 2026. Earlier accounts and projects might or might not receive it.